**Telling the report that shrinking verbosity is a win**

When a Claude-powered app is graded on verbosity, a falling number is good news, and the `/claude-api hillclimb` report can be told so. With no declaration at all, the report simply infers metrics from the union of the grade keys in `results.jsonl`. Declaring them in the state file `_state.json` overrides that inference. Entries such as `{"id": "pass", "kind": "binary", "label": "Pass"}` and `{"id": "quality", "kind": "judge"}` sit in the `metrics` list beside the reversed one:

```json
{"id": "verbosity", "kind": "float", "better": "lower"}
```

The reversal comes from the `better` key set to `"lower"`.